An engineer on a language-tutoring platform is adding a way for partner schools to pay for Claude usage through their own Claude organizations. The HTTP client is shared by the whole codebase, and he is about to add a beta header to every outgoing call, unsure which ones require it.

The feature involved is Linked billing, which bills Claude API requests to a customer's Claude organization after the customer approves the developer's OAuth app. It is in beta on the Claude API, and its beta header value is:

```
user-profiles-billing-2026-10-01
```

The header is required only on requests that send `billing_policy`. A request without `billing_policy` doesn't need it. He can therefore attach the header in the code path that sets `billing_policy` and leave the platform's other calls unchanged as far as this beta is concerned.